**An agent someone is waiting on**

When a long Claude agent run holds up a person's next step, duration may matter more than a small difference in quality. Anthropic's internal, directional tests cut run time by between 7% and 47%, giving up a few points of score, by stating that time matters and letting the model see the time already spent. Among Claude Platform's cost-for-intelligence tradeoffs, this lever is the elapsed-time clock.